Nadia has just inherited a large application from a team that moved on. She wants to ask questions about how the code fits together in the same place where she already talks to Claude, without opening file after file by hand.

Graphify, a plugin listed in the Claude Marketplace, fits her situation. It connects Claude to a user's Graphify workspace, where repositories are indexed. From inside Claude, Nadia can then do four things: explore the codebase's structure, trace dependencies, assess the impact of a change, and recall repository knowledge that Graphify holds. She starts from the plugin's marketplace page, which has an "Add to Claude" link. She also needs a Graphify account, access to an indexed workspace, and a repository that is ready to query.